**Our Claude Tag bot tried to call an internal API from Slack and said a host was blocked. What decides that, and who fixes it?**

Agent Proxy decides it. Agent Proxy is the network boundary between the sandbox where Claude Tag works on a channel task and everything outside it. It checks the request's destination against three allow layers: a credential's allowed websites, an allowed domain entry that applies to the channel, and the network access setting of the environment the sessions run on. One layer allowing the host is enough, provided no blocked domain stops it. If none of the three allows it, the request is blocked, and Claude writes the name of the blocked host in the Slack thread so that an admin knows what to add.